**The `resource.action` naming convention for Claude for Government Compliance API events**

`resource.action` is the dotted pattern followed by event types in the Claude for Government Compliance API, a read-only feed of administrative audit events. The part before the dot names the resource and the part after it names what happened, as in `user.signed_in`, `org.renamed`, or `api_key.revoked`. The set of types is not fixed, since new ones may be added over time. A collector that meets a type it does not recognize should forward the event rather than reject it.